**Eleven Bedrock models for asynchronous summaries**

Eleven Claude models on Amazon Bedrock can be used to summarize earlier messages while new turns keep arriving: Claude Fable 5.1, Mythos 5.1, Fable 5, Mythos 5, Opus 5.5, Opus 5, Opus 4.8, Opus 4.7, Sonnet 5.5, Sonnet 5, and Haiku 5.5. Claude Opus 5.6 and Sonnet 5.6 are absent from this list, although Amazon Bedrock (bedrock-runtime) includes both. The Messages API feature covering these eleven models is background compaction, a beta turned on with `compact-2026-09-04`.